Embedding a Zoom web SDK across origins while using SharedArrayBuffer calls for two response headers, according to the Zoom plugin's Web SDK Embedding guide for Claude. One header must be set to `same-origin` and the other to `require-corp`. The first is `Cross-Origin-Opener-Policy: same-origin`, abbreviated COOP, and the second is `Cross-Origin-Embedder-Policy: require-corp`, abbreviated COEP.